A finance analyst reviewing her engineering team's Claude Code spend sees more output tokens than the short replies on screen seem to justify. Nobody on the team remembers switching on anything special.

One place to look is extended thinking, which Claude Code enables by default because it significantly improves performance on complex planning and reasoning tasks. Thinking tokens are billed as output tokens. Depending on the model, the default thinking budget can be tens of thousands of tokens per request.

For hard planning work the team can leave the default in place. For simpler tasks, developers can reduce costs by lowering the effort level with `/effort` or in `/model` at the Claude Code prompt.